**`environment_archived`**

`environment_archived` is an error code of the Claude API's beta Update Environment method, `POST /v1/environments/{environment_id}`. It comes with HTTP status 400 and means that the environment named in the path is archived, so it cannot be updated. Like the method's other specific codes, it appears as the value of `error.details.error_code` in the response body.